**A message without tool use is the natural end of the run**

Ask Claude for the weather in Paris and the sum of 15 and 27 through the beta SDK tool runner, and the loop finishes by itself as soon as Claude sends a message containing no tool request. No count of rounds is involved unless you supply one. To add such a count, set the iteration cap, which is called `MaxIterations` in Go, `.maxIterations()` in Java, `maxIterations` in PHP and C#, and `max_iterations` under its base name.